**Q: I always thought anything labelled beta was automatically excluded from zero data retention. Is that true of Claude's advisor tool?**

Not for this feature. The advisor tool, which lets an executor model get guidance from a more capable advisor model, is in beta on select models and is also eligible for zero data retention (ZDR). The advisor's output is returned in the API response, and nothing is stored server-side afterward.

The restriction comes from the model you choose. Covered Models, such as Claude Opus 5.6, require 30-day data retention unless your organization qualifies to use them with ZDR, and this holds when the Covered Model is only the advisor. A request from an organization or workspace that doesn't meet the requirement fails. Claude Opus 5.5 isn't a Covered Model.